`propagation.setGlobalPropagator(...)`, from `@opentelemetry/api`, registers the propagator that the Anthropic TypeScript SDK uses to send the `traceparent` and `baggage` headers. A propagator puts OpenTelemetry context into request headers. The call is the application's job, because creating a `TracerProvider` from `@opentelemetry/sdk-trace` does not register any propagator.

```typescript
trace.setGlobalTracerProvider(provider); // no propagator yet
propagation.setGlobalPropagator(
  new CompositePropagator({
    propagators: [new W3CTraceContextPropagator(), new W3CBaggagePropagator()],
  }),
);
```

The three propagator classes in this code are exported by `@opentelemetry/core`.